**When a 4.6 advisor is refused but Opus 4.7 works**

A Claude API request can fail with `400 invalid_request_error` because its beta advisor tool names `claude-opus-4-6` or `claude-sonnet-4-6` as the guiding model, yet pass the pairing rule with `claude-opus-4-7`. This happens when the executor, meaning the top-level `model`, is `claude-sonnet-5` or `claude-haiku-5-5`. Fifteen values of the tool's `model` field suit those two executors: the Opus models `claude-opus-4-7`, `claude-opus-4-8`, `claude-opus-5`, `claude-opus-5-5` and `claude-opus-5-6`; the Sonnet models `claude-sonnet-5`, `claude-sonnet-5-5` and `claude-sonnet-5-6`; `claude-haiku-5-5`; the Fable models `claude-fable-5`, `claude-fable-5-1` and `claude-fable-5-2`; and the Mythos models `claude-mythos-5`, `claude-mythos-5-1` and `claude-mythos-5-2`.